**Q: Can I decide where my Claude requests get routed on the partner clouds, or is it always automatic?**

You have a choice. Amazon Bedrock provides two kinds of endpoint for Claude Sonnet 4.5 and later models: global endpoints, which use dynamic routing, and regional endpoints, which give guaranteed data routing. Pick regional on Bedrock when you want that guarantee, and remember that the pair is offered from Claude Sonnet 4.5 onward. Claude Models on Google Cloud (Google managed) has three endpoint types to choose from: global, multi-region and regional.